# Managed Rooms and Room Templates Compared in the Zoom Conference Room Connector API

The Zoom plugin in Anthropic's knowledge-work-plugins repository lists 20 operations for the Zoom Conference Room Connector API, on 9 path templates and under 5 tags. Half of them belong to two tags with five operations each, Cisco/Polycom Rooms and Room Template. The remaining ten fall under Api Connector (7), Account (2) and Participant (1).

The two five-operation tags have the same structure. Each has a collection path for listing and creating, and an item path for getting, updating and deleting.

| Action | Cisco/Polycom Rooms | Room Template |
|---|---|---|
| Collection path | `/crc/managed_rooms` | `/crc/room_templates` |
| List (GET) | `ListManagedRooms` | `ListRoomTemplates` |
| Create (POST) | `CreateaManagedRoom` | `CreateaRoomTemplate` |
| Item path | `/crc/managed_rooms/{deviceId}` | `/crc/room_templates/{templateId}` |
| Get (GET) | `GetaManagedRoom` | `GetaRoomTemplate` |
| Update (PATCH) | `UpdateaManagedRoom` | `UpdateaRoomTemplate` |
| Delete (DELETE) | `Deleteamanagedroom` | `Deletearoomtemplate` |

They differ in how one item is identified. A managed room is addressed by its device ID, `{deviceId}`, whereas a room template is addressed by `{templateId}`.

A second difference is that the `/crc/managed_rooms` prefix is shared with another tag. The path `/crc/managed_rooms/account_setting` belongs to the Account tag and is not counted among the five Cisco/Polycom Rooms operations. A GET request there reads the Cisco/Polycom room account setting through `getCiscoPolycomRoomAccountSetting`, and a PATCH request changes it through `UpdateCiscoPolycomRoomAccountSetting`. The inventory lists no comparable setting path under `/crc/room_templates`.